On his first day working with a clone of the Anthropic SDK for Ruby, a junior engineer knows that the project has tasks for things such as testing, but he cannot remember their names and would like to see a list.

In the anthropics/anthropic-sdk-ruby repository, running `rake` by itself, with no task name after it, shows all runnable commands. CONTRIBUTING.md gives the invocation as:

```bash
$ bundle exec rake
```

The same prefix with a task name runs that task. CONTRIBUTING.md shows two of these: `bundle exec rake test` runs the tests, and `bundle exec rake docs:preview [PORT=8808]` previews the documentation. For anything else, the bare command is the way to discover what is available.